Three places should never hold the credential that an application uses to call the Claude API: a prompt, code that runs on the client side, and source control. A secrets manager is the right home for it, along with rotation on a regular schedule. A suspected leak calls for deleting or disabling the credential. These practices apply to Developer API keys, the secrets issued through the Claude Console.